After a successful token refresh, a Zoom integration should store the refresh token that has just been returned and stop using the previous one. Holding on to the old token is a common Zoom OAuth mistake, as is neglecting refresh-token behavior and the token lifecycle in general. These warnings belong to the partner-built Zoom plugin in Anthropic's knowledge-work-plugins repository, which gives them in its `/setup-zoom-oauth` skill.